A video streaming company is building another Docker Compose install of the MCP tunnel that connects its catalog tools to Claude Enterprise. The engineer wonders whether each install needs a fresh certificate authority (CA) when the team supplies its own certificates.

An existing one can often be reused. Under the "your own CA" option, reuse a CA already created for that option if it is active on the tunnel and setup hasn't refused it. Use its `ca.crt` and `ca.key`, skip creating and adding a CA, and delete the working copy of `ca.key` afterward. The copy in `data/own-ca` remains for setup.

Under "your own server certificate", use the `ca.crt` of an active CA created for that option and skip the same two steps. A new CA would take one of the tunnel's two places.